**Update options for Claude Desktop on 3P**

Claude Desktop in third-party (3P) deployments offers administrators three ways to handle updates:

1. **Leave auto-update enabled.** This is the recommended choice, because fixes reach users with no IT intervention.
2. **Switch to a slower release channel.** Devices still receive releases, but later.
3. **Disable auto-update.** The organization distributes each new version through its MDM (mobile device management) system on a schedule it chooses.

The options differ in how soon a release arrives and in who does the work of delivering it.